# True or false: sending images to Claude with the Anthropic C# SDK

**"Every image must be base64-encoded."** False. An `ImageBlockParam` accepts three kinds of `Source`. `Base64ImageSource` carries encoded data, `UrlImageSource` carries a `Url`, and `FileImageSource` refers to a Files API id.

**"`Data` on a `Base64ImageSource` is a file path."** False. It holds the base64 string. For a picture on local disk, the program reads the bytes and encodes them first:

```csharp
string imageData = Convert.ToBase64String(File.ReadAllBytes("chart.png"));
```

**"The encoded string is sent together with its format."** True. `MediaType` is set next to `Data`, for instance `MediaType.ImagePng` for a PNG.

**"Two images require two requests."** False. A single user message can hold more than one image block.

**"Images in one message may use different source types."** True. The call below to `claude-opus-5-6` combines the encoded PNG with an image given by URL, and a text block asks about both.

```csharp
var response = await client.Messages.Create(new MessageCreateParams
{
    Model = "claude-opus-5-6",
    MaxTokens = 1024,
    Messages =
    [
        new UserMessageParam
        {
            Content = new List<ContentBlockParam>
            {
                new ImageBlockParam { Source = new Base64ImageSource { Data = imageData, MediaType = MediaType.ImagePng } },
                new ImageBlockParam { Source = new UrlImageSource { Url = "https://example.com/chart.jpg" } },
                new TextBlockParam { Text = "What is in these images?" },
            },
        },
    ],
});
```

**"Where the picture lives suggests which source to use."** True. A file on disk fits `Base64ImageSource`, a web address fits `UrlImageSource`, and an image that already has a Files API id fits `FileImageSource`.